**A create request with `system`, `tools` and a summary**

A create request can compact a conversation on a Claude message thread (beta header `message-threads-2026-08-12`). Threads are append-only, which rules out swapping earlier turns for a shorter version in place. Instead, write a summary in your code, send it as an ordinary message along with `system` and `tools`, and continue from the new response `id`. No additional beta header is involved, and the method works on every model and platform that supports threads.